Avoiding a duplicate SDK in a TypeScript project's dependencies comes down to upgrading packages together. Take a project that uses `@anthropic-ai/vertex-sdk` at a version before v1: that package requires a core SDK below version 1, so raising only the core package makes the package manager add an extra, older copy. The same holds for `@anthropic-ai/bedrock-sdk`, `@anthropic-ai/foundry-sdk`, `@anthropic-ai/aws-sdk` and `@anthropic-ai/google-cloud-sdk`. Bring each one to v1 alongside the core package, `@anthropic-ai/sdk` 1.0.0, where Claude API version `2026-10-21` first comes into use.